**An overnight session and a template that inserts the date**

A study helper on Claude Sonnet 5.5, a model with preserved thinking, fills the current date into its system prompt on every call. A student working late sends a message after midnight, and that request can fail. The cause is that the altered date changed the content preceding the thinking already in the chat, making that thinking invalid. Holding the system prompt constant and announcing the date in a final message prevents this failure of the Claude API's prefix check.